Each step of the single-agent-loop skill, from Anthropic's anthropics/single-agent-loop-kit repository, has a "Done when" condition. The audit is done when the person has seen the inventory and agreed the verdicts. The baseline is done when the current system has a score the person trusts. Merge finishes when one pair of subagents is merged and compared, fold when one subagent is folded and compared, and keep-as-a-tool when one kept subagent is called as a tool and compared. Upkeep is done when the prompt, skills and ownership rules are tidy.